Kwame, a startup co-founder, is logged in to Vercel as himself and is about to generate a token so Claude can report on the company's deployments. He pauses at the scope choice, unsure whether to pick his own account or the team, and whether his login is the right place to do this at all.

For the Vercel connector in Claude Tag, the token should come from a dedicated team member seat in Vercel, and it should be scoped to the team rather than to a personal account. This matches how the connector works: Claude connects with its own credential, not a person's. Kwame therefore signs in with the dedicated seat and creates a team-scoped access token. Vercel's guide to creating one is at `https://vercel.com/kb/guide/how-do-i-use-a-vercel-api-access-token`. The token then goes into the "Claude's access token" field of the Claude Tag connect form.